**Q: I maintain an MCP server and want to tidy up an event's payload: rename one field, drop an unused enum value, add a new optional field. Which of these are safe?**

Only the new optional field. SEP-3415, the MCP Events extension proposal created 2026-10-05 (protocol revision `2026-07-28` and later), says that servers SHOULD evolve an event type's `inputSchema` and `payloadSchema` additively for the lifetime of its `name`. The reason is that a subscription can outlive the `events/list` response it was created from.

New optional fields MAY be added. Existing fields SHOULD NOT be removed, renamed or retyped, which rules out your rename. Enums SHOULD NOT be narrowed, which rules out dropping the value. If you need those breaking changes, they SHOULD be published under a new event name served alongside the old one for a migration period.